An incoming message from another Claude Code session can wait for your approval even in `bypassPermissions` mode, or in an interactive terminal plan-mode session with bypass permissions available. There are exceptions, and a sender that identifies itself as bypassing permission prompts too may get through unprompted. Should you switch out of the permission mode with messages still waiting, the inbound rules are applied again and whatever they now accept is delivered. This holding of `SendMessage` messages happens when no `crossSessionInbound` value applies.